**Q: First eval ever. I have my test cases and a prompt, and I want to compare a few Claude models. What do I actually run, and what should I keep?**

Grading needs answers first, so run your prompt on every case (an input paired with its expected answer) with each model under test, and write every answer to a file. In Claude Academy's demo recorded in August 2026, the fictional consultancy Meridian ran its extraction prompt on all 50 cases with Claude Haiku 4.5, Claude Sonnet 5, and Claude Opus 5. If an LLM judge, a second model acting as grader, scores some answers, store each verdict beside the answer it covers. That pairing lets you check the judge by hand later.